**Q: When Claude builds from `templates/viewer.html` in the algorithmic-art skill, which bits does it swap out and which does it leave alone?**

Anthropic's algorithmic-art skill, found in the anthropics/skills GitHub repository, splits the template into two groups. Claude keeps these unchanged: the layout structure, the sidebar organization, the Anthropic colors and fonts, the seed controls and the action buttons. The seed controls move between variations of the art, and the action buttons include Regenerate and Reset.

Claude replaces three things: the p5.js algorithm that generates the art, the parameter definitions, and the UI controls in the sidebar's Parameters section. Extensive comments inside `templates/viewer.html` mark exactly which parts belong to which group.